Sometimes a Skill lookup in Terraform needs `anthropic-beta` header values beyond those set for the whole provider. The Anthropic Terraform provider handles this with a list of strings on the `anthropic_beta_skill` data source, the optional `betas` argument. Whatever the list contains goes into the header in addition to the provider's own `betas`.

```terraform
variable "extra_betas" {
  type = list(string)
}

data "anthropic_beta_skill" "lookup" {
  betas = var.extra_betas

  find_one_by = {
    source = "anthropic"
  }
}
```